Two of the three caching rates on Claude Opus 4.6 sit above its $5 base price for a million input tokens, and one sits far below it. The higher rates, $6.25 and $10 per million tokens, pay for a 5-minute cache write and a 1-hour cache write respectively. The low rate of $0.50 per million tokens, one tenth of base input on this model, is the prompt caching read price.